**Q: The wording red flags in the Claude for Financial Advisors compliance skill only matter for mass marketing, right? An email to one client is exempt?**

A: No. The SEC compliance checklist in Anthropic's Claude for Financial Advisors plugin, a snapshot of the rules as of July 2026, applies its language red flags to any audience and any channel, so an email to one client is covered. One group of words it flags for rework is "guaranteed," "assure," "promise," "no risk," "risk-free," "can't lose," and "safe." The last word carries a condition: "safe" is flagged when it is used as an absolute.